**Agreeing on an MCP version with no handshake**

A Model Context Protocol (MCP) client can simply try its preferred version on a real request, placing it in both the `MCP-Protocol-Version` header and the `_meta` field `io.modelcontextprotocol/protocolVersion`. If the server supports it, the request is handled as usual. If not, the reply is an `UnsupportedProtocolVersionError` whose `supported` list lets the client choose a version both sides share and send the request again. SEP-2575 ("Make MCP Stateless", created 2025-06-18) describes this try-and-retry flow as version negotiation happening inline. That Final SEP omits later protocol changes, which the current specification records.